A bicycle-fitting calculator upgraded from Claude Opus 5 to Claude Opus 5.5 by changing only the model name. The developer wants the same depth setting as before and tried allotting a fixed number of reasoning tokens, which produced a 400.

The control to use is `output_config.effort` in the Messages API request body. Its default differs by model: `high` on Claude Opus 5, and `medium` on Claude Opus 5.6, Claude Sonnet 5.6 and Claude Opus 5.5. A request that never set effort therefore moved from `high` to `medium` with the upgrade.

Thinking is always on for those three models. They return a 400 for a thinking budget and also for `{"type": "disabled"}`, which leaves effort as the way to set thinking depth. Stating the level restores the earlier setting:

```json
"output_config": {"effort": "high"}
```